Calls to the Claude API from a newspaper's headline-suggestion tool succeed, yet the developer can't sign in to Claude Console from a newsroom desktop. The newsroom network limits outgoing traffic and already allows Anthropic's inbound IP addresses, the ones a network connects to for the Claude API, Claude Console and claude.ai.

Those addresses aren't everything a browser needs. Claude Console and claude.ai also load resources from other hosts that the inbound ranges don't cover. Sign-in is one example: it loads a browser check from hCaptcha, and it can fail if the check is blocked. To let the check load, the network team adds two entries alongside the IP rules:

```text
hcaptcha.com
*.hcaptcha.com
```

The same two entries matter for reporters who sign in to claude.ai from that network.